Elena manages operations for a small legal department and assumed the weekly AI policy check would start by itself once the plugin was installed. A week passes and nothing has run.

The ai-governance-legal plugin in Anthropic's claude-for-legal repository does not bundle a scheduled-tasks integration, and scheduled execution of its policy-monitor skill requires one. The skill, which looks for drift between a company's AI policy and its practice, instead tells users to set up a recurring reminder in their own scheduler to run the command weekly:

```
/ai-governance-legal:policy-monitor
```

Run with no argument, the command starts sweep mode, which scans the outputs folder for files saved since the last sweep. Elena can add a weekly reminder to the scheduler she already uses and have someone run the command when it comes up.